**One user profile for a whole application under Enterprise Frontier Safeguards**

Enterprise Frontier Safeguards (EFS) on Claude Platform offers a path in which a single user profile covers an entire application. Two conditions open it. You answer No to the question about your end users, and you are the one who holds the key and bucket. When both are true, you don't need more than one profile, because that profile stands for the application as a whole.

The path is shorter in one specific way: neither the eligibility check nor the eligibility mark applies to it. The steps that remain are getting the profile approved, sending its ID on every request, and verifying the setup with test requests.

A restriction comes with the arrangement. The whole-application profile belongs with the key and bucket that you hold, and you use it only with that pair.

Platform matters as well. This route is defined for Claude Platform. If you work on a cloud platform, and Claude Platform on AWS counts as one, talk to your account team first, before any user profiles are created.

A single profile also has a consequence for record keeping. Since every customer's traffic carries the same profile, the profile can't show which customer a message came from. Your application fills that gap by logging its own ID for the customer next to each message ID.